About 10 minutes, an AI tool of any kind, and concrete details about the project and how the output was reviewed: that is what an author needs to draft a disclosure of AI's part in their work. The tool does not have to be Claude. The specifics are what make the process work best. The document it produces, pairing transparency about AI with the author's accountability, is an AI diligence statement.